An effort level saved for one model can follow a Claude Code user to another model that has no saved level of its own. Version 2.1.332 brought in this behavior on November 25, 2026, for one kind of action: model switches that come from claude.ai or the Claude mobile app.